Priya administers Claude Tag for a logistics company and is linking Claude to the company's OAuth 2.0 login service. She pastes an identifier from another domain into one field, and the dialog answers: "The issuer URL must be an https URL on the same host as the token endpoint. Leave it empty to use the token endpoint as the audience."

The message appears in the **Authorization servers** section of the **Federated agent access** page, where an admin registers a server that trades Claude's short-lived identity token for an access token. It means the **Issuer URL** value isn't an HTTPS URL on the token endpoint's host. Priya has two fixes. With a token endpoint of `https://auth.example.com/oauth2/token`, she can enter the issuer identifier her server uses on `auth.example.com`, or she can clear the field.